**Our login server is in-network and we haven't published split metadata. I've seen two different procedures mentioned for MCP tunnels. Which is ours?**

That depends on whether the OAuth authorization server has a route on the tunnel. In Claude Enterprise, when that server is inside your network or its source-IP allowlist blocks Anthropic, two cases replace the standard connector steps:

- **No route on the tunnel:** set up OAuth sign-in.
- **A route and no split metadata:** set the **Tunnel OAuth configuration**.

Check your tunnel's routes. If the authorization server isn't among them, you're in the first case, and otherwise you're in the second. In both, the named procedure is done in place of the usual steps for adding a custom connector, so tell the Owner before they start.